**Decision guide: what a `.catch` handler should return in a Claude Code mod**

A `.catch` handler answers in place of a mod's hook when that hook fails. Writing one in JavaScript means settling two questions for the event: what a refusal looks like, and whether to test `next.called`, the flag that says the failed hook had already passed the event on with `next`.

| Event | Refusal | Test `next.called` first? |
| :- | :- | :- |
| `tool.call` | `{ deny: 'the reason' }` | Yes |
| `prompt.submit` | `{ drop: 'the reason' }` | Yes |
| `config.set` | `{ deny: 'the reason' }` | Yes |
| `tool.check` | `{ decision: 'deny', reason: 'the reason' }` | No |
| `plugin.register` | `{ refuse: 'the reason' }` | No |

**Guarding `tool.call`.** After the guard throws or times out, Claude Code hands the same event to the handler. With `next.called` false, a `deny` stops the command and Claude reads the text. With it true, `return next(e)` gives back the result already produced, without a second run of the command. Returning `deny` at that later point has a different effect: it withholds the tool's result from Claude.

**Guarding `prompt.submit` or `config.set`.** The handler has the same shape as for `tool.call`. Return `next(e)` when `next.called` is true, and return the event's own refusal when it's false. Prompts take `drop` and configuration changes take `deny`.

**Guarding `tool.check` or `plugin.register`.** A refusal at these two events holds even when it's returned after `next` resolved, so the handler can return it unconditionally. On Claude Code v2.1.326 or later, a `refuse` at `plugin.register` keeps the other mod's whole plugin out and not just its mod.